**Q: What server does the FXMacroData plugin for Claude talk to?**

It connects to `mcp.fxmacrodata.com`. The FXMacroData plugin, listed in the Claude marketplace, includes a connector named Fxmacrodata, and that connector's entry reads "Connects to mcp.fxmacrodata.com". Take care with the similar names inside the plugin. The connector is spelled with a capital F, Fxmacrodata, while a separate skill is called `fxmacrodata` in lowercase. To test the link, the plugin provides the `/connection-check` slash command, which checks the hosted FXMacroData connection and the no-key USD catalogue.